Checking whether spans are reaching an Anthropic telemetry destination involves three values. The time of the latest successful delivery is in `last_success_at`, which is `null` if none has succeeded yet. The message for the latest failed delivery is in `last_error` and its time is in `last_error_at`, each `null` before the first failure. The Anthropic Terraform provider groups them under `delivery_health.traces` in the `anthropic_beta_telemetry_destinations` data source.